**Claude Code stopped asking about dangerous `rm` commands partway through a long run and now denies them instantly. How do I get the prompts back?**

Send a new message, which resets the count behind this behavior. In `auto` and `bypassPermissions` modes, the terminal prompt for a critical-path removal, meaning an `rm` on a target Claude Code treats as critical, can carry a two-minute countdown in Claude Code v2.1.281 and later. Once three of those prompts have timed out with no answer in the same session, Claude Code quits displaying them. From then on, any removal it would have prompted for is denied right away, until your next message starts the tally over.